**Q: Hebbia works on big document sets, so I assume its case study says RAG is the right tool for that?**

It argues the opposite. The Claude customer case study on Hebbia says that traditional retrieval methods such as RAG (retrieval-augmented generation, where relevant text is fetched and handed to a model) fall short for knowledge work. The reasoning given is that, as the volume of data grows exponentially, these methods are unable to handle the nuance, context and scale required for meaningful insights. The case study presents this as a challenge for knowledge workers across industries, who need to process complex information and extract insights from it efficiently and accurately.